# Troubleshooting: sessions wait in the queue and never start

**Symptom.** You create Claude Managed Agents sessions against a `self_hosted` environment (self-hosted sandboxes, beta), but no tool call reaches your machines and no error appears.

**Explanation.** The environment is a work queue served by an environment worker, a process you run. With no worker connected, a session stays queued rather than failing.

**Step 1: read the numbers.** Checking queue depth is part of monitoring self-hosted workers, alongside stopping sessions and workers cleanly and fixing common failures. Look at `workers_polling` as well, and treat a value that stays at 0 as the thing to explain.

**Step 2: check against your deployment pattern.** Workers are deployed in a pattern you chose. If yours is an always-on worker, confirm that the process is running. If webhooks trigger your workers, confirm that the trigger started one.

**Step 3: check the launcher if each session gets its own sandbox.** There are three ways to run one sandbox per session: the Helm chart on Kubernetes, a spawn script, and the SDK poller. Find out which one you use and verify that it is launching sandboxes. For Kubernetes, the Helm chart is the intended route.

**Step 4: check the platform.** Claude Models on Google Cloud (Anthropic managed) supports self-hosted sandboxes in beta for all models, on the condition that you write the worker yourself and have it call the Environments Work endpoints. That worker authenticates with Google Cloud credentials, because environment keys from the Claude Console don't work there. It also needs an ID that no other worker uses, sent in the `Anthropic-Worker-ID` header on every poll, since the connection check counts only workers that send it.